Some auto mode rules in Claude Code need to block an action every time, even when the user intended it or an allow exception would otherwise cover it. Release 2.1.136 of Anthropic's terminal coding tool gave the auto mode classifier a place for such unconditional blocks. Neither user intent nor allow exceptions override rules written there. The setting is named `settings.autoMode.hard_deny`.